**The UI resource in MCP Apps**

The UI resource is the part of an MCP App that the host application fetches from the Model Context Protocol (MCP) server. It contains an HTML page. For simplicity, that page is often bundled together with its JavaScript and CSS. Bundling is not the only option, because an app can also load external scripts and resources from origins that are specified in this field:

```
_meta.ui.csp
```